Japan's growing labor shortage can be eased by generative AI in three ways, in the view of an executive quoted in an Anthropic case study: automating routine tasks, raising the productivity of existing workers and providing 24/7 customer service. The executive's firm has more than 20 years of research and development in natural language processing in Japan, aimed at customer-facing services. The speaker is Takahiko Inaba, Head of AI at Nomura Research Institute (NRI).